**My admin job writes a progress line after each page of Claude message batches it handles. Where do I get at the page boundaries in Java?**

Use manual pagination, which the Anthropic Java SDK exposes through three methods on the page object. `items()` holds the current page's entries, `hasNextPage()` reports whether more remain, and `nextPage()` requests the following page at the moment you call it.

```java
import com.anthropic.models.messages.batches.BatchListPage;
import com.anthropic.models.messages.batches.MessageBatch;

BatchListPage page = client.messages().batches().list();
while (true) {
    for (MessageBatch batch : page.items()) {
        IO.println(batch);
    }
    IO.println("Finished a page");

    if (!page.hasNextPage()) {
        break;
    }

    page = page.nextPage();
}
```

Your progress line goes right after the inner loop, before the `hasNextPage()` check, so that it also runs for the last page.